**How to update a form-only MCP elicitation implementation to the SEP-1036 design**

Elicitation lets a Model Context Protocol (MCP) server request input from the user. SEP-1036 named the existing in-band behavior `form` mode and added an out-of-band `url` mode that sends users to external URLs.

**1. Confirm which text governs.** SEP-1036, "URL Mode Elicitation for secure out-of-band interactions", is a Standards Track proposal by Nate Barbettini and Wils Dawson, created on 2025-07-22. Because it is Final, it preserves the accepted design and omits later protocol changes. Compare each step here against the current specification and its changelog, which are authoritative.

**2. Review the client's capability declaration.** Declaring `elicitation` at initialization is mandatory (MUST) for any client that supports it. A client that sends `{"capabilities": {"elicitation": {}}}` can keep doing so if it handles only forms, since the empty object counts as `form` support for backwards compatibility.

**3. Name both modes once URL mode works.** At least one of `form` or `url` MUST be supported. For both:

```json
{"capabilities": {"elicitation": {"form": {}, "url": {}}}}
```

**4. Add `mode` to the server's form requests.** This field is the sole difference from the earlier form request:

```json
{
  "jsonrpc": "2.0",
  "id": 1,
  "method": "elicitation/create",
  "params": {
    "mode": "form",
    "message": "Please provide your GitHub username",
    "requestedSchema": {
      "type": "object",
      "properties": {
        "name": { "type": "string" }
      },
      "required": ["name"]
    }
  }
}
```

The `message` and `requestedSchema` parameters need no edits.